**Q: Before tasks, what happened in MCP if a tool finished but its result got lost?**

The client had to call the tool again. SEP-1686, the Model Context Protocol (MCP) tasks proposal created on 2025-10-20, reported that clients at that time had no way to explicitly retrieve a tool call's result after the call had completed. A dropped result therefore could not be fetched, and repeating the call was the only route to it.

The proposal singled this out as undesirable for tools expected to take minutes or more. Its answer was the task primitive and task ID, which let a client query results up to a server-defined duration after the task completes, on servers that support tasks.